**Q: Where in Claude do I set how long managed connector tokens last?**

Token lifetimes and lifecycle are managed by systems other than Claude. Under Enterprise-managed auth, the Team and Enterprise feature that lets admins authorize Claude connectors for a whole organization, they are managed by the connected authorization server. If the connector uses IdP-managed auth, where your identity provider signs users in, the identity provider manages them too. With Claude-issued auth (beta), no identity provider is needed, which leaves the connected authorization server. This matters when you revoke someone's access, because existing sessions end when the connector's access token expires or is revoked.